Five squads report to Grace, a head of engineering, and each prepares its retrospective differently. Engineers who cover on-call for another squad find handoff notes in an unfamiliar shape. One squad, though, has tuned its process in Claude Cowork and gets drafts everyone likes.

That squad customized `/tech-debt`, the Engineering plugin skill that drafts a sprint retro from the closed cycle and team channel. The customized skill now knows their tracker, their channels, their template, and what counts as a theme versus a status update.

A customized Claude Cowork skill like this can be shared with teammates. Grace asks the squad to share theirs, so that every squad runs the same retro prep and on-call handoffs read the same way across the organization.